If you were invited by email (beta) to a doc made with Claude Docs, you can have Claude work on it alongside you. Claude is able to carry out some, not all, of the actions your access permits, and the content it reads ends up in a chat in your own account. The way in is at the top of the doc: a button labeled "Start chat," which reads "Chat" after you've begun one.